**Whiteboarding Claude Managed Agents: how many boxes do I draw?**

*I'm presenting the architecture to my team tomorrow and want the core pieces right.*

Draw three. The first box is the agent config, which holds the tools, skills, model and system prompt. It is versioned, and you reuse it from run to run. The second is the environment config, which describes the sandbox where tools execute. That one is reusable across agents, so several agent boxes can point at it. The third is the session, meaning a single run of an agent.

You supply the two configs yourself. Anthropic runs the agent loop and provisions a sandboxed container for each session, unless the environment is `self_hosted`, in which case the tools execute on your own worker.